Hundreds of entries crowd the Azure key vault of a car-rental company, and nobody can say which system created which. Before the fleet-support agent's self-hosted Claude Managed Agents server starts adding more, the developer wants its entries recognizable at a glance.

`secret_store.prefix` (`CMA_SECRET_STORE__PREFIX`) is the start of the name of every secret that the server creates. It is required whenever `secret_store.type`, the choice of secret manager for vault credentials, is set. The allowed final character depends on the type:

- `aws_secrets_manager` and `hashicorp_vault`: `/`
- `gcp_secret_manager`: `-` or `_`
- `azure_key_vault`: `-`

For Azure, then, the prefix ends in a hyphen:

```yaml
secret_store:
  type: azure_key_vault
  prefix: fleet-agents-
  vault_url: https://my-vault.vault.azure.net
```

A prefix such as `fleet-agents/` would suit AWS Secrets Manager or HashiCorp Vault, but it breaks the rule for `azure_key_vault`.